**Reference: tools in the Tella connector for Claude**

The Tella connector, listed in the Claude marketplace, brings a user's whole Tella video library into Claude. The user edits, polishes, manages and publishes videos through plain-language chat, and the connector supplies Claude with named tools. The lists below group tool names from the listing by purpose.

**Cutting and general edits**
- `cut_clip`
- `cut_clip_by_transcript`
- `delete_clip`
- `apply_video_edits`
- `auto_crop`

**Visual and audio additions**
- `add_zoom`
- `add_layout`
- `add_blur`
- `add_highlight`
- `add_overlay`
- `add_text_overlay`
- `add_sound_effect`

Most names in this second group match items in what the listing calls Tella's "signature polish," which Claude can apply on the user's behalf. That polish consists of automatic zooms, camera and screen layouts, backgrounds, blurs, highlights, overlays and background music. The listing's auto-polish feature also names sound effects.

**Creating content**
- `create_video`
- `create_source`
- `add_library_item`

**Playlists and playlist groups**
- `create_playlist`
- `delete_playlist`
- `add_video_to_playlist`
- `create_playlist_group`
- `delete_playlist_group`

**Tags**
- `create_tag`
- `delete_tag`
- `add_video_tag`

**Sharing**
- `add_collaborator_to_video`

Playlists, playlist groups and tags each have both a create tool and a delete tool among these names. Two tool names cover cutting a clip, `cut_clip` and `cut_clip_by_transcript`, and two cover overlays, `add_overlay` and `add_text_overlay`.